**Someone else on my team registers keys in Claude. What exactly do I send them after building the Cloud KMS key for CMEK?**

Send the key's full resource name. That string is what the person adding a customer-managed encryption key (CMEK) in Claude needs to identify your Google Cloud KMS key. It spells out the project, location, key ring and key:

```text
projects/<your-project-id>/locations/<region>/keyRings/<your-keyring-name>/cryptoKeys/<your-key-name>
```

You don't have to assemble it by hand. In the Google Cloud console, go to the key ring details page, open the **Actions** menu for the key, and click **Copy resource name**. Pass along the copied value in full, from `projects/` through the key name.